**A deleted setup object that won't go away**

You corrected the setup error on a Claude Enterprise MCP tunnel, deleted what the failed Argo CD sync left behind, and one object is still there. It has to be cleared as part of the cleanup that comes before the next sync. That next sync may fail right away with the message you saw the first time, in which case one further sync is the fix. To release the lingering object, open it with a tool such as `kubectl edit` and take out the finalizer `argocd.argoproj.io/hook-finalizer`.